**Q: How can I tell when someone toggles the setting that lets API keys do sensitive things in our Claude Console org? Is it logged?**

Yes, the Compliance API's Activity Feed records it. A change to **Allow API keys to perform sensitive actions** appears as an `api_key_sensitive_actions_enabled` update in `claude_organization_settings_updated`. Look for those two identifiers: the second names the organization settings activity, and the first names the specific update.

The setting lives on the Claude Console Security page and controls whether API keys may send sensitive Admin API requests, such as inviting members, changing roles, or replacing the IP allowlist. By default, no type of API key can send them, and an access token with the `org:admin` scope is the expected credential.